Project tags and chat tags in Claude Enterprise are self-reported. People choose the project or tag for their work, and Claude does not check that the work actually belongs to it. Setting a tag to "Predefined values only" limits what users can pick from, but the values on that list, such as `CC-1042`, are not checked against the organization's finance systems.